**I'm new to admin work. I edited our allowed organizations and told a colleague to close the Claude Desktop window so it would update faster, but nothing changed. What did I miss?**

Closing the window isn't enough. Your colleague needs to quit Claude Desktop and then open it again.

Quitting and reopening gets a change to the device sooner when a user is signed in to your organization there. It works for edits to the **Allowed organizations** list and for the **Block other accounts after a member signs in** switch, the two Enterprise Admin Console settings that control the block on other accounts. Check which account your colleague is using, because a device where a blocked account is signed in doesn't get the change.